**`stop_reason` in a tool-using conversation (Claude Messages API)**

`stop_reason` on a Claude Messages API response equals `tool_use` when Claude is requesting a tool call. In the Claude Cookbook's weather example on Claude Sonnet 5.5, the first response came back with `tool_use`, and the follow-up that contained the final answer came back with `end_turn`. That second value made the loop condition false, so the tool loop ended. The Anthropic Python SDK exposes the field as an attribute:

```python
print(f"Stop reason: {response.stop_reason}")
while response.stop_reason == "tool_use":
    ...  # run tools and send a follow-up request
```